**An error that even `/compact` couldn't escape**

On Claude Code releases older than v2.1.172, a session could get stuck with the same entitlement error on each request that followed, and `/compact` hit it too. Running `/clear` recovers such a session. Releases older than v2.1.268 also gave no restart notice, closing the hint with `run /usage-credits to turn them on, or /model to switch to standard context`. Both details concern the error `Usage credits required for 1M context`.